The first time a Slack channel request depends on a person's own connector, meaning a connected tool like their drive, calendar or CRM accounts, that person gets a question from Claude before the connector is used. Claude then goes on to use it in the thread. This ask-first step is how Claude Tag (beta) handles personal connectors, according to Anthropic's Claude changelog entry of September 24, 2026.